**Same setting, different token counts**

The team behind a support-ticket triage service tuned its thinking setting carefully on Claude Opus 5.5. They copied that value over when switching to Claude Opus 5.6 and assumed their cost forecasts would still hold.

That assumption needs testing. The setting is effort, sent to the Claude API as `output_config.effort`, and it is the main control for how much the model thinks. A given effort level doesn't produce the same amount of thinking on Claude Opus 5.6 as it does on Claude Opus 5.5.

To recalibrate, begin at `medium`, the default, and run a set of real tickets at several levels. Include `low` among them. For each level, compare three measures: the quality of the results, the tokens used, and the cost per task. Those numbers show which level suits triage on Opus 5.6.